**Who should we pick as Claude champions?**

*We're rolling out Claude company-wide, and I've been told to find "champions." I assume that means whoever uses Claude the most?*

Heavy use is only part of it. In Claude Academy's playbook for organization-wide rollouts, champions are enthusiastic adopters who help drive adoption among their peers, and a good one has three traits. First, they are a power user already getting value from AI tools. That value can come from Claude or from another tool, so prior Claude experience isn't required. Second, they are willing to build and experiment on behalf of their team. Third, admins trust them to help gather feedback from their department and to surface blockers.